**We plan to run self-hosted Claude Managed Agents. I assumed we'd still need an MCP tunnel to get at our internal tools. Is that right?**

No tunnel is needed. With self-hosted Claude Managed Agents, your own server connects to Model Context Protocol (MCP) servers from inside your network, so agents can use internal tools without an MCP tunnel. What you configure instead is the server's allowlist of MCP hosts, which begins empty, plus extra steps for hosts at private addresses.

Self-hosting is something you request: contact your Anthropic account team for access. If you belong to a Claude Console organization that already has access, sign in to the Claude Console and switch to that organization.